**Briefing: Zoom Phone API names that are easy to get wrong**

Developers who work from the Zoom plugin's Phone reference (`skills/rest-api/references/phone.md`, in Anthropic's knowledge-work-plugins repository) will meet several paths, methods and operation IDs that cannot be guessed from their neighbors. An operation ID is the name that identifies an endpoint, and all paths here follow the base URL `https://api.zoom.us/v2`.

**A singular path segment.** The AI call summary detail for a user comes from GET `/phone/user/{userId}/ai_call_summary/{aiCallSummaryId}` (`getUserAICallSummary`). The segment is `user`, without the "s" found in the `/phone/users/` prefix of the other per-user call log endpoints.

**One job, two methods.** Adding a client code to a call history takes PATCH on `/phone/call_history/{callLogId}/client_code` (`addClientCodeToCallHistory`). The same job on a call log takes PUT on `/phone/call_logs/{callLogId}/client_code` (`addClientCodeToCallLog`).

**An ID that does not echo its path.** GET `/phone/call_history/{callHistoryUuid}` gets call history, yet its operation ID is `getCallPath`. The other single-record reads are named more predictably: `getCallHistoryDetail` for GET `/phone/call_history_detail/{callHistoryId}`, `getCallLogDetails` for GET `/phone/call_logs/{callLogId}`, and `getCallElement` for GET `/phone/call_element/{callElementId}`. Each of the four uses a different placeholder.

**A singular-sounding ID that removes everything.** Call queue numbers are assigned with POST `/phone/call_queues/{callQueueId}/phone_numbers` (`assignPhoneToCallQueue`). DELETE on that same path unassigns all of the queue's phone numbers, even though its operation ID, `unassignAPhoneNumCallQueue`, reads as if it handled one. The single-number operation is `unAssignPhoneNumCallQueue`, with a capital "A" in "Assign", and it is a DELETE on `/phone/call_queues/{callQueueId}/phone_numbers/{phoneNumberId}`.